`accountSettingsRegistration` is the Zoom Accounts API operation that gets an account's webinar registration settings, and `accountSettingsRegistrationUpdate` is the operation that updates them. Both belong to the Accounts tag and use one path, differing only in HTTP method, as listed in the Accounts reference of the partner-built Zoom plugin for Claude:

```
GET   /accounts/{accountId}/settings/registration
PATCH /accounts/{accountId}/settings/registration
```